A packaging supplier reviews four prospects. One wrote back, one asked to be taken off the list, one address came back as undeliverable, and one ignored everything. Which should he keep contacting?

Under the outreach-composer skill in Anthropic's Small Business plugin, the sequence stops for all four, each with its own handling:

- **They replied.** Stop, and hand the conversation to the owner.
- **They asked to be removed.** Stop permanently and record it.
- **The email hard-bounced.** Stop, and mark the contact bad so no other skill retries it.
- **Four touches brought no engagement.** Stop, because according to the skill a fifth does not convert and just annoys.

The supplier therefore takes over the reply himself, the removal is logged as permanent, the dead address is flagged, and the silent prospect, once four messages have gone unanswered, gets no fifth.